**Q: I'm building a state machine for Managed Agents workflow runs. Can I assume every run goes running first, and is running again right before it ends?**

Neither assumption holds. In Claude Managed Agents (beta), `workflow_run.status_running` is emitted when a workflow run starts to execute and again each time it resumes after being idle. `workflow_run.status_idle` is emitted each time the run goes idle, whatever the cause. A run that starts idle emits `workflow_run.status_idle` first, so idle can be its opening status. A run can also end while idle, and then no `workflow_run.status_running` comes between its idle event and `workflow_run.status_ended`. Allow repeated switches between running and idle, an idle start, and a direct transition from idle to ended.